**Getting a bad session in front of Anthropic after the share failed**

Oskar, a physics graduate student, watched Claude Code struggle with his simulation scripts and wanted Anthropic to see it. He agreed to share the transcript from a survey prompt, but Claude Code answered `Couldn't share the transcript.` His plan now is to copy the whole conversation into a text file and work out where to send it.

Claude Code has a direct route. At the prompt he runs:

```text
/feedback
```

This command sends the transcript together with a description of what happened, so Oskar can explain where the scripts went wrong. `/feedback` is unavailable in some environments, and in that case he needs another way to report the error. If his other Claude Code requests are failing as well, he should check his network connection, since a network error can stop a transcript upload.